**Our capacity chart goes flat after every deploy. I assume oncall-kit's runner example would say the fleet itself is dropping out?**

Not when a particular second condition holds. The fictional runner-infra triage reference in Anthropic's oncall-kit covers the case where a capacity chart flatlines after every deploy, the metric emits one series per pod, and a consumer reads the first series. That combination usually means the consumer is reading a dead pod's last minutes rather than the live fleet, so the fault lies in how the data is read. The example's fix is to aggregate across series at the query, using max or sum, and never to index into the series list. It records the pattern as seen once, in the invented incident INC-149.